**Coaching session: a founder prepares to apply for EFS on Claude Platform**

A founder whose company sells a research chatbot brought four assumptions about Enterprise Frontier Safeguards (EFS), a beta offering, to a colleague who knew the process.

Her first was that EFS could be running by Friday. The colleague explained that only companies approved by Anthropic can turn it on, that review in the Verification Portal can take several weeks, and that the program is for established organizations verifiable from public records.

She then expected separate forms for everything. On Claude Platform, he said, the EFS application also takes in Enterprise Data Controls. For an organization that already has Legacy zero data retention (Legacy ZDR), it adds a data retention exemption for Covered Models, meaning the models that require data retention.

Third, she planned to start from the internal organization that her staff use. Because the chatbot runs in a separate customer-serving organization, he told her to apply from that one and link the internal organization after approval. Opening the portal from the internal organization any earlier can block the link.

Last, she believed approval would extend to the chatbot. Her customers prompt the model and get open-ended responses, which makes the product a promptable offering, and the application doesn't cover those. It covers her internal use. A product that was not promptable would be covered, with EFS set up through one user profile for the whole application. For the chatbot, every customer needs to apply for EFS or for Legacy ZDR, unless Anthropic lets her company check eligibility itself. Customers whom she asks to apply follow "Apply from a vendor's link" in place of the standard application.